**Q: I'm new to the Anthropic Terraform provider. Is there a way to pull a list of my environments into a configuration?**

Yes. The Anthropic Terraform provider, which manages an Anthropic organization and Claude Managed Agents resources as code, includes a data source named `anthropic_beta_environments`. It returns environments in a read-only list attribute called `items`.

```hcl
data "anthropic_beta_environments" "all" {}
```

The provider installs from the Terraform Registry when you run `terraform init` on a configuration that uses `source = "anthropics/anthropic"`. That is its only official address, and a provider installed from any other address could read your Anthropic credentials. The provider is in public beta, so breaking changes may require updates to your configuration.